**The internal client library I maintain was written the week Claude's Message Batches API launched, and it has no delete method. Did the author skip it?**

Most likely there was nothing to wrap yet. The Message Batches API, which handles large batches of messages asynchronously, opened in beta on October 8, 2024. Anthropic added support for a delete endpoint in that API on December 19, 2024, more than two months later and two days after the API stopped requiring a beta header on December 17, 2024. A library dating from October 2024 predates the delete endpoint, so that is a method you can add now.